**Questions and answers about AWS Continuum**

**What does AWS Continuum claim to deliver?**
Its Claude marketplace listing makes two claims about results. Users can see which security risks are real, and users can drive each one to a tested fix. The end point that the listing names is a fix that has been tested.

**What kind of product is it, and where is it listed?**
AWS Continuum appears among the plugins on the Claude marketplace. The address of its page is claude.com/marketplace/plugins/aws-continuum.

**Does it only find risks, or does it also help fix them?**
The listing covers both. Finding risks is the first of four actions it names, and fixing them is the last. The full description is: "Discover, prioritize, validate, and remediate security risks across the software development lifecycle with AWS Continuum, right from your coding agent." Prioritizing and validating risks sit between discovery and remediation in that list.

**Which part of software development does it address?**
The stated reach is the software development lifecycle, that is, the stages software goes through during its development. The listing says the plugin's four actions on security risks work across that lifecycle.

**Where does a developer use it?**
A developer uses AWS Continuum directly from their coding agent, according to the listing. That applies to all four actions, from discovering a security risk through to remediating it.